The Keyword Opportunity Table is part of the output of `/seo-audit`, a skill in Anthropic's marketing plugin. It lists 15-25 keyword opportunities sorted by opportunity score, with columns for keyword, estimated difficulty, opportunity score, current ranking, intent and recommended content type. The opportunity score is high, medium or low, based on the combination of search demand, difficulty and relevance to the user's business.